A partnerships coordinator admits she has not shown a partner's confidentiality agreement to a lawyer, even though the triage cleared it, and she is unsure what to bring to that conversation. For a non-lawyer in this position, the nda-review skill of Anthropic's commercial-legal plugin (claude-for-legal repository) has Claude generate a 1-page brief on the GREEN NDA, GREEN being the result that routes to signature.

The brief names the counterparty and states the NDA direction, mutual or one-way. It lists the playbook checks that were run and anything the team's playbook didn't cover. It explains what could go wrong if the agreement is signed as-is, and it ends with the three things to ask the attorney. Claude still does not move on to signature until she gives an explicit yes that an attorney has reviewed it.